**Reviewing a chain of dependent branches**

Priya splits large features into small pull requests, each built on the one before: a schema change, then the API layer, then the UI. To get Claude's feedback, she has been checking out every branch in turn, running a review, and copying the comments into the right pull request by hand.

Claude Code 2.1.352 (December 17, 2026) added an option for this workflow. `/code-review --stack` reviews a branch together with the branches it is stacked on in a single run, and it groups the findings by branch. From her UI branch, Priya runs:

```
/code-review --stack
```

Adding `--comment` sends each finding to its own branch's pull request, so a schema bug lands on the schema pull request:

```
/code-review --stack --comment
```